**Q: I'm new to administering Claude Desktop on 3P. In Code, Claude sometimes spins up a separate session to handle a task. What is that, and can I switch it off?**

Those are nested sessions: separate sessions that Claude starts for a task. In Claude Desktop on third-party (3P), you stop them through `disabledBuiltinTools`, the configuration key that removes tools. Add both of these names to it:

```
mcp__ccd_session__start_session
mcp__ccd_session__hand_off_to_session
```

Make the change wherever your devices get their configuration. For an MDM profile or a bootstrap server, put the names in the profile or the server's response. The tool picker in the in-app configuration window and the Enterprise Admin Console doesn't offer them, so there you import your full configuration as JSON. A console import replaces the existing configuration, so begin from your current one.